Adding a weather helper to a ski-resort operations assistant seemed harmless, but the next session failed to start with a 400 error. The lead agent's own servers hadn't changed; only the new helper brought in a forecast MCP server.

The cause is the network check that Claude Managed Agents (beta) applies with a `limited` environment. At session creation, the host of each declared MCP server must appear in `allowed_hosts`. The check covers the session's agent and also every agent listed in `subagents.predefined_agents` or `workflows.predefined_agents`, so one helper's unlisted host blocks the whole session.

There are two ways out. Add the forecast server's host to `allowed_hosts`, or set `allow_mcp_servers` to `true` in the environment's networking, which switches this check off. The two agent lists belong to the `multiagent_20261001` type, which isn't available on Amazon Bedrock.